Lucía's Claude Code mod was supposed to change one setting. After she loaded it, her other preferences vanished, and her attempt to alter `env` did nothing.

Both symptoms follow from how Claude Code (v2.1.304 or later) applies a `{ value }` returned by a `settings.read` hook during its own reads. Any key missing from `value` is unset, so she must start from the `value` that `next(e)` gives her and spread it: `{ value: { ...read.value, spinnerTipsEnabled: false } }`. Each key she changes has its whole value replaced in the session's merged settings, provided her new value fits that key's schema. Keys that Claude Code reads from each source separately, `env` among them, can't be changed this way.

On a Team or Enterprise login or a managed machine, the built-in guard can also skip the hook in a mod she installs or loads with `--plugin-dir`.